**Q: I'm new to mabl. Through the Claude plugin, can I only create tests, or can I set up the surrounding things as well?**

Tests are only one of the things the creation tools are named for. The mabl MCP server, listed as the mabl plugin in the Claude marketplace, includes these eight tools:

```
create_mabl_application
create_mabl_branch
create_mabl_credentials
create_mabl_data_table
create_mabl_environment
create_mabl_flow
create_mabl_plan
create_mabl_test
```

Going by their names, they cover applications, branches, credentials, data tables, environments, flows, plans and tests. All eight share the prefix `create_mabl_`, followed by the kind of object. The one for tests is `create_mabl_test`, and the other seven are named for different mabl objects.